`anthropic-version` and `anthropic-beta` are the two headers listed for the Claude API's beta Remove a Telemetry Destination Workspace endpoint, which deletes one workspace from a telemetry destination's workspace list. Each is optional. `anthropic-version` takes a string, such as `2026-10-21` in the curl examples for this endpoint, and `anthropic-beta` takes an array of AnthropicBeta values.